**Q: I've got Claude streaming text and ElevenLabs streaming audio back. Once streaming works, playback takes care of itself, right?**

No. Continuous audio playback is a separate challenge that a production voice assistant built with Claude and ElevenLabs must solve beyond basic streaming. Audio arrives in chunks, and those chunks must play seamlessly, without gaps or crackling. That requires careful buffer management and pre-buffering strategies.

The Claude Cookbook notebook "Low latency voice assistant with ElevenLabs" lists playback among its key implementation challenges, next to microphone input, conversation state and audio quality. For a working example, see the Cookbook's Python script `stream_voice_assistant_websocket.py`, which uses a custom audio queue for gapless playback along with WebSocket-based text-to-speech.